**Q: My loop calls `runner.append_messages()` on every message, and it suddenly raised right after a compaction. What happened?**

You were handling the compaction response. In the Anthropic Python SDK tool runner with the `compact-2026-09-04` beta, the message with `stop_reason == "compaction"` is about to take the place of the runner's messages. For that reason, while your loop body is processing it, `append_messages()` raises, and so does replacing `messages` through `set_messages_params()`. Params other than the messages can still be changed at that point. A simple fix is to skip your message edits on that iteration:

```py
for message in runner:
    if message.stop_reason == "compaction":
        continue
    # append or replace messages here
```